**How to turn on auto mode in Claude Code**

Auto mode is the Claude Code permissions mode in which Claude decides which actions may run and a classifier screens each tool call first. These steps come from Anthropic's announcement of March 24, 2026. At that date the mode was a research preview for Team plan users, with Enterprise and API access planned for the following days, and it supported Claude Sonnet 4.6 and Opus 4.6.

**Before starting.** Choose an isolated environment. Anthropic says auto mode lowers risk relative to the `--dangerously-skip-permissions` flag, which bypasses permission checks, but does not remove risk entirely, so it still recommends isolation.

**From the command line**

1. Start Claude Code with the enabling flag:

```
claude --enable-auto-mode
```

2. Press Shift+Tab to cycle through the modes until auto mode is reached.

**On Desktop or in the VS Code extension**

1. Open Settings -> Claude Code and toggle auto mode on.
2. Inside a session, open the permission mode drop-down and select auto mode.

Desktop users have an organizational default to keep in mind. Auto mode is disabled by default on the Claude desktop app, and Anthropic's instructions for admins say it can be toggled on through Organization Settings -> Claude Code.

**What may change during use.** According to Anthropic, auto mode may have a small impact on token consumption, cost, and latency for tool calls.